**Restarted text after `fallback` block: hide the old copy, or delete it?**

Hide it. When Claude refuses a turn that uses Resumable Messages (beta on the Claude API) and another model takes over, a `fallback` block appears in the content. The other model then restarts any refused text that had no tool result after it, which leaves you with an earlier copy and a new one.

Treat the two places differently. Take the earlier copy out of your display, so the reader sees only the version that follows the `fallback` block. Leave the earlier copy in `messages`, because every complete block goes back to the API as you received it. If your interface renders directly from the `messages` array, filter at render time and leave the array untouched.